Well-presented documentation and useful prompting guidelines helped the recruiting company micro1 get exactly what it wanted when it implemented Claude for AI-conducted technical interviews. Claude also stood out, in micro1's view, "for its general intelligence and ability to truly understand technical queries." Both assessments, quoted in Anthropic's case study, came from Aruj Mahajan, micro1's Lead Engineer.